**Q: I'm new to all this. I looked up our Managed Agents agent with the `anthropic_beta_agent` data source in Terraform, and `client_tool_results` came back null. I assume that means web_fetch can't use any links that our custom tools return?**

It means the opposite. In the Anthropic Terraform provider's `anthropic_beta_agent` data source, `web_fetch.url_sources.client_tool_results`, found under `tools.agent_toolset_20260401.configs`, reports which custom tools' results contribute URLs that the agent's web_fetch tool may fetch. The attribute is null when it has not been set, and the unset state allows every custom tool's results. A null value therefore tells you that this attribute excludes none of your custom tools as a source of URLs. The attribute is read-only, and the provider is in public beta.